**all-MiniLM-L6-v2 in "Tool search with embeddings"**

`sentence-transformers/all-MiniLM-L6-v2` is the embedding model in the Claude Cookbook recipe "Tool search with embeddings". It is a lightweight model whose embeddings have 384 dimensions, and it is downloaded from HuggingFace on first use. The recipe loads it in Python with the `SentenceTransformer` class:

```python
from sentence_transformers import SentenceTransformer

embedding_model = SentenceTransformer("sentence-transformers/all-MiniLM-L6-v2")
```

It is separate from the Claude model in the recipe, which is `claude-sonnet-5-5`.